The Claude pane in Claude for Word, the Microsoft Word add-in, reopens the most recent conversation for a document when it is opened in a file where it was used before. A notice states that this has happened, and selecting "New chat" starts a fresh conversation. The behavior differs in a copy of the document, or in the same document under another name or folder: there the pane offers the earlier conversation, and selecting "Continue" reopens it.